On its first run, `ant auth login` opens a browser and has you select a workspace for your Claude API access token. An organization choice comes before it only when you belong to more than one organization.

```bash
ant auth login
```

The initial selection can be changed. The authentication options of the `ant` CLI include switching to a different workspace or organization, and they also cover signing in on a computer that has no browser.